Workflow logs must never show tokens or environment variables, and a workflow's `permissions:` block should stay as small as possible. Coding agents working on GitHub Actions in the anthropics/claude-agent-sdk-typescript repository get both instructions in one sentence of the repository's CLAUDE.md: "Keep each workflow's `permissions:` block minimal, and never print tokens or environment variables in workflow logs."